**How to break out Claude Tag spend by Slack channel and member**

Claude Tag is the Claude product in Slack. Its cost is available from the beta Get Cost By Dimension endpoint of the Claude API, using an API key with the `read:analytics` scope or an Admin API key. Organizations with HIPAA readiness enabled receive a 400 error from this endpoint.

1. Request the three relevant dimensions:

```bash
curl -G https://api.anthropic.com/v1/organizations/analytics/cost \
    -H 'anthropic-version: 2026-10-21' \
    -H 'anthropic-beta: analytics-usage-cost-2026-08-24' \
    -H "Authorization: Bearer $ANTHROPIC_API_KEY" \
    -d 'starting_at=2026-09-01T00:00:00Z' \
    -d 'group_by[]=product' \
    -d 'group_by[]=slack_channel_id' \
    -d 'group_by[]=claude_tag_user_id'
```

2. Keep the rows whose `group.product` is `claude_tag`. The rest belong to other surfaces, among them `chat`, `claude_code`, `cowork`, `office_agent`, `claude_in_chrome`, `claude_design`, `chat_cowork_unified`, `claude_meetings`, `science` and `cc_security_autopatch` (Claude Security's work for the organization). Rows that can't be tied to a known surface may show null, and some unattributed usage shows as "other".

3. Read `group.slack_channel_id` for the channel where the usage originated. Expect null for usage outside Slack, for some Claude Tag usage with no recorded channel, and for anything recorded before channel attribution was enabled.

4. Match `group.claude_tag_user_id` against Slack user IDs (for example `U0123ABCDEF`). It will not match claude.ai user IDs.

5. Retain the rows where the member is null. Usage not attributed to one person, such as `monitoring` (Claude watching a channel it was asked to monitor) and `proactive` usage that Claude initiated, has no user ID, so the per-member rows alone can fall short of the Claude Tag total.

All three fields stay null unless they are in `group_by[]`. Grouping by `claude_tag_user_id` cannot be combined with `group_by[]=rbac_group_id` or the `rbac_group_ids[]` filter.